Suppose an MCP App inside Claude fetches data from `https://api.example.com`, loads its scripts from `https://cdn.example.com`, and embeds `https://editor.example.com` in an `<iframe>`. External origins are blocked by default, so all three have to be declared, each under its own key:

```json
{"_meta": {"ui": {"csp": {"connectDomains": ["https://api.example.com"], "resourceDomains": ["https://cdn.example.com"], "frameDomains": ["https://editor.example.com"]}}}}
```

The nesting runs from `_meta` to `ui` to `csp`, which is why the setting is called `_meta.ui.csp`. The embedded site works only if Claude allows that origin for the connector as well.